Step 5 of the Common Room plugin's account-research skill, in Anthropic's knowledge-work-plugins repository, handles combined-reasoning questions such as "Is Stripe a good fit?" It has Claude compare the account's size, industry, tech stack and hiring to the ICP, meaning who the user's company sells to, taken from the company context. Claude also notes timing signals: funding, trial status and an activity spike. For each conclusion, Claude is to say which returned values it rests on.